A request for higher limits is a way for an organization to ask for more Claude API allowance than it currently has. It exists in addition to automatic placement on a usage tier, the level that carries the organization's spend limits (monthly cost) and rate limits (requests and tokens per minute). The documentation topic titled "Requesting higher limits" covers it.